Front desk staff at dental offices click a button that shortens an appointment reminder to fit a text message. They want the shorter message and nothing else, and they want it quickly. The developer, using Claude Opus 4.8, has been considering a filter to strip any extra suggestions.

A lower effort level may make the filter unnecessary. The effort parameter tunes intelligence against token spend, and Claude Opus 4.8 respects its levels strictly, especially at the low end. At `low` and `medium`, the model scopes its work to what was asked and does not go beyond the request. That behavior is good for latency and cost, which suits a one-click rewrite.

One caution applies before reusing the setting elsewhere: on moderately complex tasks, Claude Opus 4.8 at `low` effort has some risk of under-thinking.